A survey-analysis consultancy runs an agent that writes and executes scripts in a locked-down cloud environment. One script calls Claude with a key supplied by the client's organization. It began failing in some runs while passing in others, and the developer suspected a flaky network and added retries.

A platform change is the likelier cause. On December 15, 2026, the Claude API started rejecting more calls from Claude Managed Agents cloud sandboxes whose network access is `limited`. A call that uses another organization's API key or token was one example of what got rejected. The errors reached sandboxes in stages, which would explain why results differed between runs.

A sandbox where the call still succeeds may simply not have received the change yet. List the Claude API calls made from inside `limited` sandboxes, note whose credential each uses, and move the affected ones. Anthropic's page "Claude API restrictions in limited sandboxes" names the calls and how to move them.